**`ccr_agent_proxy_profile_updated`**

`ccr_agent_proxy_profile_updated` is the Claude Compliance API activity, returned by `GET /v1/compliance/activities`, that records an update to the configuration of a Claude Code agent proxy profile. Such a profile is a named, reusable bundle of access policy. The `profile_id` field identifies it, for example "capp_01HX...". The optional `github_access_changes` array describes how the profile's GitHub repository access changed. It holds one entry for each GitHub App installation whose access changed, with the installation given in `github_installation_id`. An update that left GitHub access untouched has an empty array.